**`get_page_text` (Claude API beta browser toolset)**

`get_page_text` is an action in the Claude API's beta browser toolset that returns a page's visible text content as plain text, prioritizing article content. It is suited to articles, documentation and other text-heavy pages. Its input type, `BetaBrowserGetPageTextInput`, has a single field, the optional `tab_id`.

```json
{
  "type": "tool_use",
  "id": "example_id_6",
  "input": { "tab_id": null },
  "name": "get_page_text",
  "toolset_name": "browser"
}
```